The Claude API skill is an open-source Agent Skill released on April 29, 2026. It gives Claude up-to-date reference material for building on the Messages API and Claude Managed Agents across eight languages. The skill is bundled with Claude Code. It is also available in the Anthropic skills repository at github.com/anthropics/skills, under `skills/claude-api`.